On Monday a sailing school's developer must tell the instructors what is wrong with the 750 cases that test their navigation tutor on the Claude API. He needs results that a script can count.

A per-case LLM auditor, one isolated model call per eval case, returns a structured verdict. Its prompt specifies this shape:

```
Return JSON: {"case_id": "...", "flags": {"ambiguous": {"flagged": bool, "reason": "..."}, ...}, "overall": "ok" | "review" | "broken"}
```

`case_id` identifies the case. `flags` holds an entry per issue, such as `ambiguous` or `gold_suspect` (a doubtful reference answer), each with `flagged` and `reason`. `overall` is one of `"ok"`, `"review"` or `"broken"`. He clusters the results by flag type and surfaces the top issues with example case IDs, so the instructors can open specific cases. The findings go to them as observations and suggestions, since an eval's authors usually have context that an outsider lacks.